The Zapier Integration gives Claude access, through conversation, to the apps that Zapier connects and to a user's custom workflows. Zapier links thousands of apps through pre-built workflows, automating processes across a software stack. In its May 1, 2025 announcement of Integrations, Anthropic gave two examples: Claude automatically pulling sales data from HubSpot, and Claude preparing meeting briefs based on the user's calendar.